**How to get a content brief with no connectors**

The content-strategy skill in Anthropic's Small Business plugin (repository anthropics/knowledge-work-plugins) studies sales, adds seasonality and produces a prioritized 30-day brief on what to push, which offers to run and what to hold. It stops at strategy, so it supplies neither a posting calendar nor creative assets. Running it without any connected tool is a supported path, not a degraded one.

**1. Export the sales history.** Claude asks for an upload and names the export by the label that appears in the app. Set the range to the last 90 days.

- In QuickBooks, open Reports, choose "Sales by Product/Service Detail", and export to Excel or CSV.
- In PayPal, open Activity, then Download, and take "Completed transactions" as CSV.
- In Square, open Reports, then Item Sales, and export as CSV.

**2. Upload one file.** A single export is enough, since each carries product name, date, revenue and usually quantity.

**3. Paste a list if there is no export.** A list of what sold and roughly when also works. In that case Claude is to say plainly that the read is rougher, and then run the analysis anyway.

**4. Review the four groups.** Claude identifies the top 3–5 performers by the metric the owner chose, the bottom 3–5 slow movers to consider holding or repositioning, items trending up (gaining momentum in the last 30 days), and items trending down.

When the history covers less than 3 months, Claude falls back to industry seasonality benchmarks for the business's category, such as retail, services or e-commerce.